The business-pulse skill in Anthropic's Small Business plugin works with five accounting ledgers: MYOB, NetSuite, QuickBooks, Xero, and Zoho Books. Whichever one is connected serves as the system of record for cash, revenue, and AR (accounts receivable), and the pulse report shows the number the owner's bookkeeper or controller sees. The skill treats the ledgers as peers, with none taking precedence over another. Metrics and sections are the same across them, and only the tool names change.